Claude for Teachers protects data with AES-256 encryption at rest and TLS 1.2 or better in transit. Every system that holds the data requires multi-factor authentication, and only staff who need access have it. Third-party audits and penetration testing take place annually, and Anthropic's certifications, including SOC 2, are at its Trust Center. Before adding a new subprocessor, Anthropic gives advance notice and allows 15 days to object. Districts may audit Anthropic's controls once a year.